**Hi all! Our agent's style preferences read differently than they did a few sessions ago. What are the steps to pull up the earlier wording in Python?**

It takes two calls against the memory version endpoints of Claude Managed Agents. A memory version is the immutable `memver_...` snapshot recorded each time a memory in a memory store changes. List the versions of that one memory, choose an ID, then retrieve that version and read its `content`:

```python
for v in client.beta.memory_stores.memory_versions.list(store.id, memory_id=mem.id):
    print(f"{v.id}: {v.operation}")

version = client.beta.memory_stores.memory_versions.retrieve(
    version_id, memory_store_id=store.id
)
print(version.content)
```

Here `store` and `mem` are your store and memory objects, and `version_id` is the `memver_...` ID you picked from the list. Memory stores are a public beta feature, so if `client.beta.memory_stores` is missing, upgrade to the latest SDK release.